**Finding the session that an API trigger started**

After a script starts a Claude Code cloud scheduled task over HTTP, a person may want to follow the run live, look over its changes, or pick up the conversation by hand. All three happen in a browser, at a link such as `https://claude.ai/code/session_01HJKLMNOPQRSTUVWXYZ`. That link is the `claude_code_session_url` field in the JSON that the research preview `/fire` endpoint returns on success. The same JSON includes `claude_code_session_id`, for example `session_01HJKLMNOPQRSTUVWXYZ`, and `"type": "routine_fire"`.